# Troubleshooting: an organization owner can't change an item on the Config page (Claude for Government)

**Symptom.** You are an organization owner in Claude for Government, and a setting, connector or plugin on your organization's Config page in the admin portal can't be changed. Read the label on the item, because two different labels point to two different causes.

**The label reads "Locked by your tenant."** This marking appears on settings. It means that the right to change the setting belongs to a tenant administrator alone. Being an organization owner isn't enough, so take the request to a tenant administrator.

**The label reads "Inherited from your tenant."** This one appears on connectors and plugins, and it identifies those that the tenant added. They are visible on the organization-level Config page but can't be edited from there. You can, however, add a connector or plugin of your own under the same name. When the names match, yours takes priority over the inherited one for your organization's members.

**Related symptom: members get the organization's connector instead of the tenant's.** Check whether your organization has added a connector with the same name as an inherited one. If it has, this is expected behavior, since the organization's item outranks the inherited item of that name for your members. Plugins follow the same rule.

| Label | Applies to | What an organization owner can do |
|---|---|---|
| **Locked by your tenant** | Settings | Ask a tenant administrator, the only role that can change it |
| **Inherited from your tenant** | Connectors and plugins | Not edit it on this page; add one with the same name, which takes priority for members |